A technical writer working in a clone of the Anthropic SDK for Ruby would like to see how the repository's documentation looks before handing her work to a reviewer. She asks whether the project has a ready-made way to do this.

The anthropics/anthropic-sdk-ruby repository has a rake task for it, named `docs:preview`. CONTRIBUTING.md gives the command under the heading "Documentation Preview":

```bash
$ bundle exec rake docs:preview [PORT=8808]
```

The command is run through `bundle exec rake`, like the repository's test task, and it is shown with a bracketed `PORT` setting whose value is 8808. If she forgets the task's name, running `bundle exec rake` by itself shows all runnable commands.